Stepping backward through results is currently possible on just one Claude Managed Agents (beta) list endpoint, the sessions list at `GET /v1/sessions`. Code that parses list responses should separate two cases. A `null` backward cursor means the client is on the first page of sessions. A missing field means the endpoint has no backward pagination at all. The field that carries this backward cursor is `prev_page`.